A freelance developer named Tomasz is finishing an Android app for a dental clinic. The Zoom virtual agent appears on screen, but the native code that should hear back from the web page is never called.

This symptom is listed as "Bridge Callback Never Fires" on the Android troubleshooting page of the virtual-agent skill in the Zoom plugin, a partner-built Claude plugin in Anthropic's `knowledge-work-plugins` repository. The bridge is the connection between the page's JavaScript and the app's native code, and the page gives two checks for it.

The first concerns timing. JS bridge injection should run after page load and after the SDK is ready, so Tomasz confirms that both have happened before his injection runs.

The second concerns names. The names given to `addJavascriptInterface` must match the injected handler names, so he compares the two sets side by side and corrects any difference.